**Q: We summarize thousands of customer documents overnight in bulk. With EFS on in our Google Cloud project, I figure every job and every Claude model is covered?**

Don't assume that. Enterprise Frontier Safeguards (EFS, beta) on Claude models on Google Cloud (Google managed) doesn't cover batch prediction, so overnight jobs that run as batch prediction fall outside it. Batch prediction isn't the only limit either, as the other EFS limits apply on this platform too.

For model coverage, check with Google, which publishes the list of models that EFS covers at https://docs.cloud.google.com/gemini/platform/models/partner-models/claude/enterprise-frontier-safeguards. Look up the model you intend to call there before you offer EFS to an end customer.